A letter reaches an employment counsel at a retail chain with a bold header marking it as a settlement communication, yet the body reads like a list of threats. She asks whether the header alone makes it protected.

According to the `/demand-received` skill in the litigation-legal plugin of Anthropic's claude-for-legal repository, it does not: "protection attaches from conduct and context, not merely from labeling." The skill tells Claude to research the settlement-communication protections applicable in the forum, which means FRE 408 in federal court and the state equivalent otherwise.

Claude is then to capture two separate things in the triage. One is the label, if the demand carries any. The other is a first-pass read of whether the substance is in fact a compromise discussion. For her letter, the triage would note the header and assess the body separately.